**Keeping unneeded API fields out of Claude's context**

An API often sends back more than a task calls for. A room booking API's `GET /rooms` endpoint, for instance, includes every room's floor and cost center, though Claude has no use for them when finding a free room. Passing such fields along only takes up space, because whatever an MCP tool returns lands in Claude's context. The fix belongs in the tool: trim the API's response before returning it. The `find_available_rooms` tool does so by giving Claude just each room's `id`, `name` and `seats`.